`endpoint.url_validation`, `bot_installed` and `app_deauthorized` are the three setup and lifecycle events listed in the Team Chat webhook guide of the Zoom plugin for Claude. Zoom fires `endpoint.url_validation` at setup only, when the Bot Endpoint URL (the address that receives the bot's webhooks) is configured or changed. `bot_installed` fires at installation, when the bot is added to an account. `app_deauthorized` marks uninstallation, when the bot is removed from an account.